**`compact-2026-09-04`: saw this beta name in a pull request. What problem does it solve, and can I assume it works everywhere?**

It's the Claude API's on-demand compaction beta. It matters on models with preserved thinking, such as Claude Mythos 5.2 and Claude Opus 5.5, where changing anything already sent invalidates the `thinking` blocks after the change. Two designs have no natural append-only form (one that adds to the history without rewriting it) otherwise: background compaction and keep-tail compaction, which retains recent turns verbatim. This beta supplies that form for both.

Don't assume universal support. The Compaction and preserved thinking page names the beta's models and platforms, so confirm yours there first, then measure it as one more scheme alongside what you have.